A moving company's dispatcher app wants to nudge its agent when a truck finishes loading. The developer reuses a credential tied to just that one agent session, and the nudge is refused.

The nudge is a `user.message` event sent to a Claude Managed Agents session with async tools (beta, header `managed-agents-2026-04-01`). The API rejects that event when the request uses either of two kinds of credential:

- one that Anthropic issued to the agent's environment
- one that Anthropic limited to a single session

The status is 403 or 400, so error handling that watches only for 403 can miss this case. The fix is to send the message from the developer's application instead. For the dispatcher app, the "truck loaded" signal should go to the company's backend, which then sends the `user.message` without relying on the environment's or the session's credential.